**Q: With tlsTerminate on, does srt reject every CONNECT that isn't TLS? That's what I'd expect.**

Only if you ask it to. With `network.tlsTerminate` set, Anthropic Sandbox Runtime (srt) answers `200` to a CONNECT for an allowed host that is not in `excludeDomains`, then reads the client's first bytes. When those bytes are a TLS ClientHello, the message that opens a TLS handshake, srt terminates the TLS inside the SRT process, on the tunnel's own socket. When they are something else, the connection is tunnelled opaquely, as it was before. Setting `refuseOpaqueTunnels` changes that second case, and the non-TLS CONNECT is refused instead.